The budget-countdown marker is the signal behind task budgets, a beta feature of the Claude API. It is injected server-side throughout the conversation and shows Claude how many tokens remain in the current agentic loop. On a supported model such as claude-opus-5-6, the marker updates as the model generates thinking, tool calls and output, and as it processes tool results. Claude paces itself by this number.